A two-cell ablation is a cheap test of whether a suspect block in a Claude prompt is load-bearing, meaning that results depend on it. One cell runs the cleaned prompt opener, and the other runs the cleaned opener plus the suspect block. In a measured case involving a forced-reasoning ritual, the cells landed within 2% on cost and tied exactly on the held quality gate. The ritual was dead weight at the scale the test could detect.